**Interleaved thinking by model family on three cloud platforms**

When Claude thinks after a tool returns, before its next call or its answer, that is interleaved thinking. Through the Messages API, support for it varies by platform. This passage takes each model family in turn across Claude Models on Google Cloud (Google managed), Microsoft Foundry (hosted on Anthropic) and Microsoft Foundry (hosted on Azure).

*Fable and Mythos.* The Google-managed platform and Anthropic-hosted Foundry both have the feature available for Claude Fable 5.2, Claude Fable 5.1, Claude Fable 5, Claude Mythos 5.2, Claude Mythos 5.1 and Claude Mythos 5. Azure-hosted Foundry lists no model from either family.

*Opus.* Six versions have Available status on the first two platforms: Claude Opus 5.6, 5.5, 5, 4.8, 4.7 and 4.6. On Azure hosting the set shrinks to Claude Opus 5.5, Claude Opus 5 and Claude Opus 4.8.

*Sonnet.* Claude Sonnet 5.6, 5.5 and 5 are available on all three platforms. Claude Sonnet 4.6 is the exception in this family: it appears on the Google-managed platform and on Anthropic-hosted Foundry, and is missing from the Azure-hosted list.

*Haiku.* This family looks the same everywhere. Claude Haiku 5.5 is Available on all three platforms, and Claude Haiku 4.5 is in beta on all three. Claude Haiku 4.5 interleaves only when the request combines extended thinking, which is deprecated, with the `interleaved-thinking-2025-05-14` beta header.